To get a law student to the answer without handing it over, Claude is told to shrink the question in stages. After a wrong reply it asks something narrower, like "What facts does the court rely on?" If the student is stuck, it narrows further with a prompt such as "Before we go to the holding — what's the procedural posture?" These instructions sit in the drill step of the `cold-call-prep` skill, in Anthropic's claude-for-legal Law Student plugin.